# Worked example: a follow-up question to a subagent in the Python Claude Agent SDK

This program runs a custom subagent, `endpoint-finder`, and then resumes it to ask about its findings. A subagent is a separate agent instance that Claude invokes through the Agent tool.

```python
import asyncio
import re
from claude_agent_sdk import query, ClaudeAgentOptions, AgentDefinition, ToolResultBlock

AGENTS = {
    "endpoint-finder": AgentDefinition(
        description="Locates and catalogs API endpoints in a codebase.",
        prompt="You find and document API endpoints. Report each endpoint's path, method, and handler.",
        tools=["Read", "Grep", "Glob"],
    )
}

def extract_agent_id(block: ToolResultBlock) -> str | None:
    parts = block.content if isinstance(block.content, list) else [{"text": block.content}]
    for part in parts:
        if match := re.search(r"agentId:\s*([\w-]+)", part.get("text") or ""):
            return match.group(1)
    return None

async def main():
    agent_id = None
    session_id = None
    try:
        async for message in query(
            prompt="Use the endpoint-finder agent to find all API endpoints in this codebase",
            options=ClaudeAgentOptions(allowed_tools=["Read", "Grep", "Glob", "Agent"], agents=AGENTS),
        ):
            if hasattr(message, "session_id"):
                session_id = message.session_id
            for block in getattr(message, "content", None) or []:
                if isinstance(block, ToolResultBlock):
                    agent_id = extract_agent_id(block) or agent_id
    except Exception as error:
        print(f"Session ended with an error: {error}")

    if agent_id and session_id:
        async for message in query(
            prompt=f"Resume agent {agent_id} and list the top 3 most complex endpoints",
            options=ClaudeAgentOptions(
                allowed_tools=["Read", "Grep", "Glob", "Agent"], agents=AGENTS, resume=session_id
            ),
        ):
            if hasattr(message, "result"):
                print(message.result)

asyncio.run(main())
```

The first loop collects two values. It saves `session_id` from any message that has one, and it searches every `ToolResultBlock` for the `agentId:` text. Since `block.content` is not always a list, the helper wraps a non-list value as one text part before applying the regular expression. The try/except is there because a single-shot `query()` raises after yielding an error result.

The second call spends those values in different places. The session ID goes into `ClaudeAgentOptions` as `resume=session_id`, while the agent ID is interpolated into the prompt string. `AGENTS` is handed to both calls, which meets the rule that a custom agent's definition be identical in the original query and the resuming one.